# Decision guide: changing an MCP App's app tools while a view is open

App tools are tools registered in an MCP App's view (one rendered instance of the app's UI in Claude) that let Claude change what is on screen. They can be enabled, disabled, updated, removed, or added while the view stays open. The right call in the MCP Apps SDK, `@modelcontextprotocol/ext-apps`, depends on how the tools were registered.

| Situation | What to call |
| - | - |
| A tool from `app.registerTool` shouldn't be usable now, such as an editing tool with no document open | `disable()` on the handle that `app.registerTool` returned |
| That tool applies again | `enable()` on the handle |
| Its definition must change | `update()` on the handle |
| It is no longer needed | `remove()` on the handle |
| A new tool is needed after `connect()` | `app.registerTool` again |
| The list returned by your `onlisttools` handler has changed | `app.sendToolListChanged()` |

**If you use a schema library,** you register with `app.registerTool`, so store the returned handle instead of discarding it.

**If you write your own JSON Schema,** the `onlisttools` handler returns the definitions. Call `app.sendToolListChanged()` each time its list differs. Both `app.sendToolListChanged` and `app.registerTool` need version 1.7.0 or later of the package.

**Before adding tools,** count them. A view holds at most 64 tools, their definitions total at most 1 MiB as JSON, and each `inputSchema` needs `type: "object"` at its root. An addition that breaks one of those limits costs more than the new tool, because Claude then can't use any tool in the view.

**Before calling `update()`,** remember that Claude can ask the user for approval again after a change to a tool's name, title, description, or input schema.